Subtitles that run too long cannot be read in time, and the builder of a Claude-powered subtitle translator notices this late. He measures line length in a quick side script, and the version he was about to recommend drops to second place.

In the `/claude-api hillclimb` eval loop, a side measurement that changes the winner cannot stay on the side. He pauses and holds the recommendation until four steps are done:

1. Put the measurement in the runner's grader, so that each result row includes it.
2. Declare it under `metrics` in `_state.json`.
3. Re-grade the variants that already ran, in place, so that old and new rounds are judged by the same yardstick.
4. Rebuild the report and the status table.

Only then does he name a winner, and anyone can confirm the line-length figures from the flow directory.